A bookkeeper at an online pet store is estimating what it will cost to put on-screen words on three ads that run 8, 15 and 90 seconds.

QuickDesign charges for auto-subtitling (`quickdesign video subtitle`) by the length of the source video: 1 credit per second, or 60 credits per minute. Each call has a minimum of 20 credits, which covers infrastructure overhead. The 8 s ad therefore costs 20 credits, the 15 s ad also costs 20, and the 90 s ad costs 90, for 130 credits across the three calls. Above the minimum the price follows the duration, so 30 s costs 30 credits and 44 s costs 44.

The quickdesign skill in the anthropics/claude-plugins-community repository gives the underlying fal.ai cost as $0.03 per minute of source video.